**Full JSON output for a Claude Code PreToolUse hook**

*Example of the complete response shape, please. Also, can the hook pass Claude a note?*

A `PreToolUse` hook, which runs before a tool call, nests its output in `hookSpecificOutput`:

```json
{
  "hookSpecificOutput": {
    "hookEventName": "PreToolUse",
    "permissionDecision": "allow",
    "permissionDecisionReason": "My reason here",
    "updatedInput": {
      "field_to_modify": "new value"
    },
    "additionalContext": "Current environment: production. Proceed with caution."
  }
}
```

For the note, use `additionalContext`. Claude Code adds that string to Claude's context alongside the tool result. `permissionDecision` takes `"allow"`, `"deny"`, `"ask"`, or `"defer"`, and `permissionDecisionReason` explains the choice, though with `"allow"` it is written only to the debug log. `updatedInput` replaces the tool's whole input, so a real hook also includes the unchanged fields.